Someone who wants to study the Quran through a Claude marketplace plugin, and who has no account for it, can do so with one whose listing says that study needs none. The plugin in question is Quran.ai, which its listing identifies as coming from Quran Foundation (quran.org) and as the official AI study companion of quran.com.